A student in a medical coding course is practicing on a note that says only "asthma," with no severity. She has concluded that the least detailed code is the right one and wants to see how a search should be worded to reflect that.

The `icd10-cm-skill` in Anthropic's Claude for Healthcare plugin (`anthropics/healthcare` on GitHub) gives Claude a rule for this. Claude calls `search_codes`, the search tool of the plugin's ICD-10 Codes connector, with this setting:

```
code_type="diagnosis"
```

The query is built from two parts: the clinical note's own wording and the specificity decided in the skill's previous step, where Claude codes exactly what the note documents. When that decision was "unspecified," the word "unspecified" goes into the search terms. For the student's note, the terms would combine "asthma" and "unspecified." The skill lists J45.909 as the ICD-10-CM code for asthma with no severity.